**Q: I have two accounts for the same site saved in 1Password. When Claude hits the login page, do I get any say in which one it uses?**

You do. With 1Password for Claude (in beta for paid Claude plans, using Claude Desktop on macOS with Claude in Chrome), Claude responds to a login page by requesting the credential from 1Password rather than asking you to type it. 1Password then shows you exactly which item from your vault Claude wants.

That single prompt gives you three choices: approve the request, swap in a different login, or deny it. You confirm your choice with biometrics. If the prompt shows the wrong account, swap it for the other one, and 1Password fills the login you picked directly on the page.